**Q: First time trying OpenTelemetry with the Anthropic SDK. My Claude calls succeed, but I get zero spans. Where do I start?**

Check three things. Start with ordering: the tracer provider, the OpenTelemetry object that creates spans and hands them to your exporter, has to be registered before the first call you want traced. In Python:

```python
from opentelemetry import trace
from opentelemetry.sdk.trace import TracerProvider
from opentelemetry.sdk.trace.export import ConsoleSpanExporter, SimpleSpanProcessor

provider = TracerProvider()
provider.add_span_processor(SimpleSpanProcessor(ConsoleSpanExporter()))
trace.set_tracer_provider(provider)
```

Next, confirm the installation. Use the latest Anthropic SDK (`pip install --upgrade anthropic` in Python), plus the OpenTelemetry SDK if your application lacks it (`pip install opentelemetry-sdk`).

Finally, look at your environment. If `ANTHROPIC_OPEN_TELEMETRY` is `false`, it turns the SDK's spans off.